A consultant at a logistics firm is about to request a proposal and wants to know which details are worth supplying so that the first draft suits the reader.

The brand-voice-enforcement skill in Tribe AI's Brand Voice plugin for Claude Cowork has Claude identify four things before writing:

- **Content type**: email, presentation, proposal, social post, message and so on.
- **Target audience**: role, seniority, industry and company stage.
- **Key messages needed**: which message pillars apply.
- **Specific requirements**: length, format and tone overrides.

This analysis is the first step of the skill's workflow, and the later tone step depends on it, because tone adapts by content type and audience. The consultant can cover most of the list in one request: a two-page proposal for a head of operations at an early-stage retailer, centered on delivery reliability and slightly less formal than usual.